Say a photographer wants a portfolio site along with a slide deck to present the same work. A cream background with serif headlines reads well for that brief, as it does for editorial and hospitality projects. It is also the look that Claude Opus 4.8 produces by default. The model's house style is not limited to web interfaces and appears in slide decks too, so the photographer could see it in both pieces. An enterprise app or a dashboard would be served poorly by the same style.